A `null` timestamp on an event you just sent to a Claude Managed Agents session means that the event is still queued behind earlier ones. The field in question is `processed_at`, which is set in ISO 8601 format once processing finishes. Three event types never show this queued `null`, because they are handled on receipt and their echo already has the value filled in: `user.custom_tool_result`, `user.tool_result` and `user.define_outcome`.